**The four MongoDB retrieval builders for Claude Managed Agents**

The MongoDB Atlas recipe in the Claude Cookbook defines four Python functions, each a plain aggregation-pipeline builder for one retrieval pattern that a Claude Managed Agent can use through its tools.

| Builder | Pattern | MongoDB stage |
|---|---|---|
| `build_vector_pipeline` | Vector search | `$vectorSearch` |
| `build_lexical_pipeline` | Full-text search | `$search` |
| `build_rank_fusion_pipeline` | Hybrid search by reciprocal rank fusion | `$rankFusion` |
| `build_graph_pipeline` | Graph traversal | `$graphLookup` |

The `$rankFusion` stage behind the hybrid builder needs MongoDB 8.0 or later.